Priya, a telecom engineer, is building a dashboard that shows two lists of numbers: those peered with carriers and the general set of peered numbers. She assumes two lists mean two permissions to request.

One is enough. The granular OAuth scopes reference bundled with the Zoom plugin for Claude (`granular-scopes.md`, which pairs each Zoom API endpoint with the permission string it uses) lists the same scope for both Zoom Phone Provider Exchange endpoints, "List carrier peering phone numbers" and "List peering phone numbers". That scope appears in two forms:

```
phone:read:list_peering_numbers:admin
phone:read:list_peering_numbers:master
```

Neither endpoint has an unsuffixed version listed, so Priya picks the `:admin` or the `:master` form, and that single scope is the one listed for both of her lists.